**Q: A teammate says we should enable fine-grained tool calling on every tool in our Claude API app because faster is always better. Should that be our default?**

For most applications, no. The Claude API's default tool streaming is perfectly adequate: it buffers argument chunks until each top-level key-value pair is complete, validates the pair against the tool's schema, and then sends it.

Fine-grained tool calling, enabled by setting `eager_input_streaming` to `True` on a tool, is meant for cases that need extra responsiveness. It delivers chunks as fast as Claude can generate them, but it does so by disabling JSON validation, which leaves your code responsible for handling invalid JSON. Use it where that extra speed is needed.